**Q: I've cleaned up ERP data for years, and I assume a duplicate key is simply a row entered twice. Does Claude for Manufacturing's data-consolidate skill treat it that way too?**

No, that is only one of the readings it allows. According to the skill's `mismatch-classes.md` reference, a duplicate key (Class 8, a key appearing more than once where it should be unique) means one of three things. It may be a genuine duplicate that needs deleting. It may be a corrected record that someone appended when it should have replaced the original. Or two systems may be using the same number space for different things. The skill applies no automatic fix for this class, and it leaves the user to say which row is real.